The Box connector is an integration listed in the Claude marketplace on claude.com. It connects Claude to an organization's enterprise content stored in Box. Its listing sums up the purpose in one line: "Find, analyze and create with Box content in Claude". Once connected, users can search Box for files, ask questions about documents, and save new or updated files to Box, while existing Box permissions and governance controls continue to apply.